Asynchronous check-ins are a harness design to consider for Claude Fable 5. A harness is the application code that starts a model run and collects its results. With an asynchronous design, that code does not block until the run ends; it checks on the run separately, for example through a scheduled job. The reason to weigh this change is duration, because an autonomous run on Claude Fable 5 can go on for hours.